A flooring installer dictates a job description for a restaurant dining room but never mentions the square footage. The restaurant manager is one text message away. Should Claude put in a placeholder or come back to him with a question?

The proposal-builder skill in Anthropic's Small Business plugin tells Claude to ask about a missing piece of job information when two conditions hold: the answer materially changes the price, and the owner can get it quickly. Square footage meets both here, since the price depends on it and the installer can get the figure fast, so the skill has Claude put it to him as a direct question. Asking is one of only two ways the skill allows a gap to be resolved. The other is to state an assumption in writing in the proposal itself, which applies when the job needs to move.